**Q: Checking my understanding before I pitch this internally: Renewal Watcher routes escalations, but our lawyers still make the call on what matters and whether to cancel. Right?**

Yes. In the Renewal Watcher managed-agent template from anthropics/claude-for-legal, escalation routing follows the escalation matrix that the team has configured, and the agent does not make the escalation judgment. The README puts it this way: "The matrix is a router, not a reviewer." It adds that a flagged playbook deviation may still be acceptable in context, and that an unflagged term may still need attention. The same limit covers the final decision. Renewal Watcher recommends an action, and a lawyer decides whether to cancel, renegotiate or let a renewal run.